Factual lookup calls for material that Claude can consult at the moment a task needs it: a database schema, a set of API documentation, a template, a worked example. On Claude Platform, such files can be bundled in the directory of an Agent Skill, where their contents enter the context window only once Claude has read them. Agent Skills class this material as reference resources, separate from instructions for flexible guidance and code for reliability.